Multishot prompting and structuring a prompt with XML tags are two prompt engineering techniques for Claude. Prompt engineering is the set of best practices for writing and improving prompts, and these two techniques belong to it along with many other approaches. Like the rest of that toolkit, they serve to communicate what is being asked and how Claude should respond.